The unit conversion table in the pitch-deck skill's PowerPoint XML reference (Pitch Agent plugin, anthropics/financial-services repository) includes points and pixels alongside inches and centimeters. It expresses each in EMUs, the unit of measurement in PowerPoint OOXML. One point equals 12700 EMUs. One pixel equals 9525 EMUs, a figure stated for 96 DPI. The point value appears in the reference's line examples, where this element sets a width of 1 point:

```xml
<a:ln w="12700">
```